**Q: Surely any change to effort busts the prompt cache? I don't see how a mid-conversation switch could avoid it.**

It depends on where the change is made. Changing the request's top-level effort value can invalidate all or part of the cache. Per-message effort, in beta on the Claude API for select models, works differently: the new level rides in a `role: "system"` message that you add to `messages`, after the content you have already sent.

```json
{"role": "system", "content": [], "output_config": {"effort": "low"}}
```

Every message ahead of that one stays as it was, and so does the top-level `output_config.effort`. The cached prefix therefore still matches. Send the `mid-conversation-output-config-2026-07-01` beta header with the request, and keep the message in place on later requests.